**My server restarted mid-job. Can I ask the API which tool calls were still pending?**

*I didn't persist anything because I assumed Anthropic tracked it.*

There's nothing to ask, unfortunately. For async tools on the Claude Messages API, where your app answers a slow call with a `tool_result` marked `status: "running"` and sends the outcome later, the API holds no server-side record of those calls. It works out a call's state purely from the conversation you send in `messages`. While your app waits on the tool, no connection stays open, no timeout is being measured, and the API never reports which calls are still running. Tracking them is your application's job, so that record has to live on your side.